# Code review: a backup command for standalone Claude Science app files

A lab member proposed this command to back up "everything" from the standalone Claude Science app on a Linux server:

```
find ~/.claude-science/orgs -iname "*figure*" -exec mv {} ~/backup/ \;
```

**Blocking: it moves the originals.** Files in the **orgs** folder should be copied and never moved, renamed, or edited, so that they can still be added to Claude. List the matches first, then copy the ones you need:

```
find ~/.claude-science/orgs -iname "*figure*"
```

**The pattern can miss files.** Names in this folder omit accented and non-English letters, and a file renamed in the app may carry its old name. Searching by extension, such as `*.csv`, helps. Expect one file per version, named like `v1a2b3c4d_Figure2.png`.

**The location may be incomplete.** If you chose another data location, search its **orgs** folder as well. The search also works on a Mac. On Windows, open `%USERPROFILE%\.claude-science\orgs` in File Explorer and search for `*figure*`.

**Chats aren't covered.** This method finds saved files only. With access to the standalone app, open a chat's menu, choose **Export session**, then **Download** for a JSON file of that single chat. The export contains no files.

**Alternative while app access lasts.** Select a project's name, then **Download artifacts…**, check the files, and select **Download** to get a zip of each file's newest version without comments. Hidden files start unchecked, and the step repeats per project. Uploaded files come from **Files**, through **Download** in the file's menu. Versions marked "(old)" are fetched one at a time with the arrows next to the version number and the **Download** icon.